# Runbook: winding down a finished project with the Anthropic Terraform provider

A project has ended. Its configuration holds a workspace, several members, a service account, a federation issuer and rule, and an OpenTelemetry destination. All of these are organization resources, which call the Admin API. The outcomes below assume that deletion protection isn't blocking `terraform destroy`.

**1. People.** Destroying an `anthropic_workspace_member` takes that user out of the workspace. The resource is meant for people whose organization role is, for example, user or developer. Organization admins and billing members can't be offboarded this way: they hold a role in all workspaces, and the API rejects both adding and removing them.

**2. Service account access.** Destroying `anthropic_workspace_service_account` removes the account from the project workspace. If the resource refers to the default workspace, the only effect is that the role goes back to `workspace_user`.

**3. The service account itself.** Destroying `anthropic_service_account` archives the account and its service account keys, and the archive is permanent.

**4. Federation.** Both `anthropic_federation_rule` and `anthropic_federation_issuer` are archived permanently on destroy.

**5. Telemetry.** An `anthropic_telemetry_destination` is deleted.

**6. The workspace.** Destroying `anthropic_workspace` permanently archives it along with its Developer API keys. Confirm first that no application still depends on those keys.

**7. Work outside Terraform.** The organization resources cover workspaces, members, service accounts, federation rules, encryption keys, and OpenTelemetry destinations. For other Admin API tasks, such as Developer API keys, invites, or a final usage report for the project, call the Admin API directly.